**Requirements review: "the model must know how much room it has left"**

A product brief for a codebase-documentation agent on the Claude API contained that line. The review split it into two separate features.

**Reading 1: context awareness.** A context-aware model tracks its remaining context window over the whole conversation and plans long-running work against that space instead of guessing at the token count. Exactly two models do this: Claude Sonnet 4.5 and Claude Haiku 4.5. Engineering effort is zero, since no option switches it on. The API inserts the tags on its own, developers never send them, and other models are not given them.

Choosing this reading therefore fixes the model, and availability narrows the choice again. Claude Sonnet 4.5 has been retired on Anthropic-operated platforms. Partner-operated platforms keep their own retirement schedules, so its status there has to be checked with each partner.

**Reading 2: an explicit budget.** If the brief really wants the team to hand the model a budget, the feature is task budgets. They are in beta and work only on models that support them.

| Need | Feature | Condition |
|---|---|---|
| Model tracks its remaining window automatically | Context awareness | Claude Sonnet 4.5 or Claude Haiku 4.5 only |
| Team gives the model a budget | Task budgets | Beta; supporting model required |

**Outcome.** The agent runs on an Anthropic-operated platform, which rules out Claude Sonnet 4.5. The brief's author must pick between Claude Haiku 4.5 with context awareness and a supporting model with task budgets, accepting beta status in the second case.